**Three misconceptions about web tools and environments in Claude Managed Agents (beta)**

An agent in Managed Agents has a toolset, which can include `web_search` and `web_fetch`, and its sessions reference an environment. Developers can easily attribute web restrictions to the wrong one of these two places.

*"The `allowed_hosts` list has nothing to do with the web tools."* It does when the environment uses `limited` networking. In that case `allowed_hosts` also applies to `web_search` and `web_fetch`. An environment with `unrestricted` networking does not limit the two tools.

*"A self-hosted environment takes the same `networking` block as any other."* For `type: "self_hosted"`, neither `networking` nor `packages` applies. The entire `config` value is the bare object:

```json
{"type": "self_hosted"}
```

A self-hosted environment also does not limit `web_search` or `web_fetch`, so running on self-hosted infrastructure is no restriction on those two tools.

*"Without `limited` networking, nothing can restrain the web tools."* The agent toolset can do so in both environment types, self-hosted included, and it works per tool. Setting `enabled: false` on a tool turns it off. Setting `allowed_domains` or `blocked_domains` on a tool restricts it while leaving it on. An agent that should read pages from a few documentation sites but never search could have `web_search` set to `enabled: false` and `web_fetch` given an `allowed_domains` list.

In summary, the environment limits the two tools only under `limited` networking, through `allowed_hosts`, while the toolset settings are available in either environment type.